Eleven tools give Claude access to Bajaj Finance information, and their names fall into four groups. Two begin with customer: `customer_details` and `customer_relations`. Three begin with loan: `loan_dues`, `loan_flexi` and `loan_summary`. Four begin with product: `product_constraints`, `product_faq`, `product_info` and `product_master_list`. The remaining two mention the EMI card: `emi_card_details` and `show_emi_card`. Together these operations, which Claude can call, make up the tool set of the Bajaj Finance connector in the Claude marketplace.